**Can any Google Cloud project call the research preview model?**

Not every customer can. On Claude Models on Google Cloud (Google managed), which Google runs as part of Google Cloud's Agent Platform, the research preview is offered to customers who have been invited. The model in question is Claude Mythos Preview. A developer who wants to learn more about it should read Anthropic's Project Glasswing page, found at anthropic.com/glasswing.